**`allowed_domains` together with `blocked_domains` is invalid**

`allowed_domains` and `blocked_domains` exclude each other within one `web_search` or `web_fetch` config entry in Claude Managed Agents (beta header `managed-agents-2026-04-01`). This Python entry carries both:

```python
{
    "name": "web_fetch",
    "allowed_domains": ["example.com"],
    "blocked_domains": ["ads.example.com"],
}
```

The API answers it with a 400 `invalid_request_error`, and the message includes `Only one of allowed_domains or blocked_domains may be set.` Removing either field makes the entry satisfy the rule.